To inspect the permissions involved before a customer sets up an Amazon S3 bucket for Enterprise Frontier Safeguards (EFS), read the copies of the setup files in Anthropic's documentation. Every role's complete policy is visible there. Treat those copies as reading material: don't deploy them, and don't take a trust policy from them. The setup comes in two forms, a Terraform file and a seven-role CloudFormation template.